Nobody at the photo-book printer can explain two numbers in the Python script that Claude runs on customer uploads:

```python
MARGIN = 36
MIN_WIDTH = 1800
```

The script ships inside an Agent Skill, a bundle of `SKILL.md` instructions and code. Anthropic's checklist calls such unjustified values "voodoo constants", and an effective Skill has none. All values in its code and scripts are justified.

The developer tracks down the reasons and records them beside the numbers:

```python
# 36 points is half an inch, the bindery's trim allowance
MARGIN = 36
# 6-inch print width at 300 pixels per inch
MIN_WIDTH = 1800
```

The values are unchanged, but a reader can now tell what each one depends on and when it should change. The rule covers all values, so a number whose reason cannot be found needs rethinking before the Skill is shared.